**Reviewing a teammate's plan: Workload Identity Federation for a service that uses Claude Models on Google Cloud (Anthropic managed). Should I approve it?**

Ask them to drop that part of the plan. A workload on Claude Models on Google Cloud (Anthropic managed) authenticates with Google Cloud credentials, so it needs no Workload Identity Federation (WIF) setup.

The Google Cloud WIF setup serves a different case: code that runs on Google Cloud compute and calls the Claude API. There, the workload exchanges a Google-signed identity token for a short-lived Claude API access token, which requires a federation issuer and a federation rule on the Anthropic side. What decides it is the service being called. The Claude API is where WIF applies, and the Anthropic-managed offering on Google Cloud takes Google Cloud credentials.